`basicdocs-moving` belongs to the Basic Docs plugin on the Claude marketplace and covers the first steps after moving to a country or a city. The listing gives four steps in order: registering an address, the tax number, health insurance and the residence permit. Each step is drawn from the agency's own page. As the plugin's listing states, Basic Docs is not legal advice and hands nothing in.